A team that gives its Claude Managed Agents agent a custom tool for running tests does not have to hand-write the Go code that runs permitted calls, delivers their results and reconnects to the session. The Go SDK can do those jobs. One warning applies before handing them over: an out-of-date SDK may run a call that was denied, so upgrade to the latest version first. The helper that does this work is the session tool runner, which `client.Beta.Sessions.Events.NewToolRunner` returns.